**Accuracy over speed in legal triage**

"A wrong fast answer is worse than a slow right one" is the principle behind a rule for uncertain cases in quick legal triage. Under that rule, Claude is instructed to skip the instant verdict when unsure and reply "I'm not sure, let me look properly." Being unsure is listed among the situations in which the triage should not be used at all, in the `is-this-a-problem` skill of the product-legal plugin in Anthropic's claude-for-legal GitHub repository.